**Q: My hunch is that grabbing a customer's latest PayPal transaction is risky when they've ordered more than once. Does the ticket-deflector skill in Anthropic's small-business plugin see it that way?**

Yes. The skill's gotchas file lists multiple PayPal transactions for the same customer as one of the cases where ticket-deflector is most likely to go wrong. It warns that a customer with two orders, one refunded and one not, will break a simple "most recent" lookup and produce the wrong draft. The file marks auto-picking the most recent transaction and proceeding without telling the owner as the bad approach, and it has Claude show the owner every match and wait for confirmation instead.